**Q: Does the `zoom-oauth` skill only have toy samples? I assumed there was nothing I could use in production.**

It has both kinds. The `examples/` folder of the `zoom-oauth` skill, in the partner-built Zoom plugin from Anthropic's knowledge-work-plugins repository, contains seven files of complete working code. Two are minimal: `s2s-oauth-basic.md` for Server-to-Server (S2S) OAuth and `user-oauth-basic.md` for User OAuth. Two are labeled as production patterns: `s2s-oauth-redis.md`, which adds Redis caching to S2S OAuth, and `user-oauth-mysql.md`, which pairs User OAuth with MySQL and encryption. The other three are `device-flow.md` for the device authorization flow, `pkce-implementation.md` for PKCE (Proof Key for Code Exchange) in single-page and mobile apps, and `token-refresh.md`, an auto-refresh middleware pattern.